**Q: Why does the screening step in a Claude cost search lean toward keeping borderline tiers? That looks wasteful.**

The cost-plausibility screen, which decides which model tiers enter the model × effort grid, is one-sided on purpose because its two possible mistakes cost very different amounts. Wrongly including a tier is cheap: the entry probe is that tier's cheapest cell, at low effort, and a fail there prunes a whole effort column. Wrongly excluding a tier is silent, since an untested tier produces no result to warn you. Only the on-fail extension trigger can catch it, by probing an above-grid tier's low cell when the top row's low cell fails and its passing cells price near that tier. So a doubtful tier stays in.